A developer building a warehouse picking assistant wants Claude to reach his MCP server, but he is not going to set up identity federation for his Kubernetes cluster. He wonders whether the Helm install is still open to him.

It is. The Anthropic Helm chart for MCP tunnels on Claude Platform (research preview) supports manual provisioning, which skips programmatic access through Workload Identity Federation. This path always starts from a tunnel created in the Claude Console. He needs the tunnel's ID (`tnl_...`), its tunnel token, which he gets from the Console, and its tunnel domain. Next he generates a certificate authority (CA) and a server certificate himself, using `openssl` 1.1.1 or later. He registers the CA in the Console and supplies the credentials to the cluster as Kubernetes Secrets.